**Briefing: the SmartBear plugin for Claude**

SmartBear is a plugin listed in the Claude marketplace on claude.com, at https://claude.com/marketplace/plugins/smartbear. Its purpose is to connect Claude to SmartBear tools, and it makes that connection through the SmartBear MCP server. MCP stands for Model Context Protocol.

*Tools covered.* The marketplace listing names nine SmartBear tools that the plugin connects Claude to:

1. BearQ
2. BugSnag
3. Collaborator
4. PactFlow
5. QMetry
6. QTM4J
7. Reflect
8. Swagger
9. Zephyr

The listing introduces these names with the word "including," so they are given as tools the plugin covers, without a claim that the set is complete.

*What the plugin contains.* Under the heading "What's included," the listing shows a single item. It is a connector, and its name is written Smartbear, with a lowercase "b," while the plugin itself is written SmartBear. The connector carries the label "Runs on your computer," meaning that it runs on the user's own machine.

*How the numbers relate.* The plugin has one connector but reaches nine named tools. It does not ship a BugSnag connector, a Swagger connector and a Zephyr connector as separate items. The Smartbear connector is the only component listed, and the SmartBear MCP server is the stated route from Claude to the tools.

*Getting it.* The listing offers an "Add to Claude" link, which opens in a new tab.